**Skills in Claude**

A skill is a set of standing instructions written for one kind of job. The user can trigger it when it would be helpful, and Claude loads the instructions at the moment the skill is triggered. That timing sets a skill apart from the system prompt and from global instructions, both of which are in every chat. Until it is used, a skill takes up little room in Claude's context window.